# Worked example: comparing OAuth2 and JWT with the Python Agent SDK

An agent built on the Claude Agent SDK for Python has analyzed an auth module with a JWT refactor in mind, and its session ID (the identifier of the saved conversation history) was captured. The goal is an OAuth2 outline that does not disturb the JWT thread, which calls for a fork.

```python
import asyncio
from claude_agent_sdk import query, ClaudeAgentOptions, ResultMessage

session_id = "..."  # captured from the analysis run


async def main():
    forked_id = None
    try:
        async for message in query(
            prompt="Instead of JWT, outline how OAuth2 would work for the auth module",
            options=ClaudeAgentOptions(
                resume=session_id,
                fork_session=True,
                max_turns=5,
            ),
        ):
            if isinstance(message, ResultMessage):
                forked_id = message.session_id
                if message.subtype == "success":
                    print(message.result)
    except Exception as error:
        print(f"Session ended with an error: {error}")

    print(f"Forked session: {forked_id}")

    try:
        async for message in query(
            prompt="Continue with the JWT approach",
            options=ClaudeAgentOptions(resume=session_id),
        ):
            if isinstance(message, ResultMessage) and message.subtype == "success":
                print(message.result)
    except Exception as error:
        print(f"Session ended with an error: {error}")


asyncio.run(main())
```

Two options work together in the first call. `resume` names the session to copy, and `fork_session=True` turns the call into a branch. The `ResultMessage` carries the ID of the new session in `message.session_id`.

The `try`/`except` is there because a single-shot `query()` raises after it yields an error result. In that situation the loop has already stored `forked_id`. A connection or process failure is different: no result message arrives, so `forked_id` remains `None`.

In the second call, `resume=session_id` appears without the fork option, so the agent returns to the original conversation and proceeds with JWT. Two observations confirm that the fork left the original history alone: the printed fork ID differs from `session_id`, and the second response still follows the JWT thread.